**Q: Am I right that I don't have to restate visit-by-visit timing under Efficacy Assessments in the clinical-trial-protocol skill's FDA template?**

You are. Section 8.1 of that template, in the anthropics/healthcare repository, says the timing of procedures and evaluations at each visit is captured in Section 1.3, Schedule of Activities (SoA), so the time points need not be repeated. The protocol should discuss all procedures at a high level, and detailed information can go in a MOP or SOP, documents separate from the protocol. Two things 8.1 does ask for are a justification for any sensitive procedures, with provocative testing and deception as its examples, and a note of approaches being used to decrease variability, such as centralized laboratory assessments.